**Design note: how we run a feedback-form project in Claude Design**

Our team builds mockups in Claude Design by chatting with Claude and reviewing the canvas. These are the working habits for the customer feedback form.

*Setup.* We import a complete design system, with styles, fonts, and components. The opening prompt states whether the form must work on mobile, tablet, and desktop or on only one of them.

*Order of work.* Core layout and content come first. Interactions, edge cases, and polish are requested afterward, in increments.

*Wording.* "This doesn't look right" is hard for Claude to act on, so we write requests like "Tighten the spacing between form fields to 8px." Known components are called by name, as in "Use the Primary Button component."

*Changing course.* Before a rethink, the author writes, "Save what we have and try a completely different approach." Claude stores the present project and says where it's saved, which lets us point back to that iteration later in the conversation.

*Review.* Nobody else sees a new design by default, because it starts private to its creator. The author clicks "Share" on web or desktop and sets who can open it and whether they view, comment, or edit. The mobile apps can't change those settings.

*Delivery.* We use "Export" in the project's upper right corner. It produces a .zip download, PDF, PPTX, Google Slides, or standalone HTML. It can also send the design to Wix, Vercel, v0, Replit, Netlify, Miro, Lovable, Hyperframes, HubSpot, Gamma, Canva, Base44, Adobe Journey Optimizer, Adobe for Creativity, or Adobe Experience Manager.